**Q: In early December 2026 I got bounced to the sign-in screen of the Claude for Government Admin Console, and afterwards I wasn't in the organization I'd switched to. Was something wrong with my account?**

What you describe matches release 2026.12.02.1, which changed browser sign-in for the Admin Console and the account pages. After that release, anyone with an older browser session had to sign in again once. A tenant administrator who had switched to another organization also had to select that organization again once. Both were one-time steps tied to the release, so signing in and choosing the organization again was all the change required of you.